`respectGitignore` decides whether Claude Code's `@` file picker leaves out files that match `.gitignore` patterns. It is a Boolean that defaults to `true` and works in any settings file. At `true`, the picker's search skips untracked files matching those patterns, though an ignored file can still be suggested, such as when you type a path beginning with `./`. At `false`, the picker includes the matching files.

```json
{
  "respectGitignore": false
}
```